Tomás edits a small trade magazine and has never written a database query. He wants his AI assistants to remember past discussions and draw on the same reference files, but he assumes that would mean hiring someone to wire several storage systems together.

Meko, a plugin in the Claude marketplace, offers one place for what it calls shared context. That term covers three things: agent memory, conversations and knowledge base documents. Context stored in Meko can be shared across agents and across harnesses, the environments that agents run in. According to Meko's listing, users don't have to stitch these pieces together, because Meko has already done that work behind the scenes. The listing says it works out of the box with natural language and that "No knowledge of SQL" is required, so by Meko's account Tomás would not need query skills to use it.